Exporting `ANTHROPIC_LOG` enables SDK logging, including request and response detail, for Claude API applications written in Python, TypeScript or Java. It helps when debugging the tool runner, the beta helper that automates the tool-use loop. Use `info` for the info level, or `debug` for more verbose output:

```bash
export ANTHROPIC_LOG=info
# or, for more verbose output
export ANTHROPIC_LOG=debug
```

The Go, Ruby, C# and PHP SDKs never read this variable, so setting it changes nothing there.